**The "Show the dashboard" step of the fraud-detection skill**

"Show the dashboard" is a step in the fraud-detection skill of Anthropic's anthropics/healthcare repository that lets the user validate results visually. In Claude Code Desktop with the preview tool available, Claude serves the run directory (`$FRAUD_OUT_DIR`) and opens it in the side-pane preview:

```bash
npx serve "$FRAUD_OUT_DIR"
```

Without that tool, Claude tries OS openers on `index.html` in order, stopping at the first that works: `open`, `xdg-open`, `wslview`, `powershell.exe start`, `cmd.exe /c start`. Headless or non-interactive runs (eval, CI, Cowork) skip the step and just report the path. A failure to open or serve must not fail the run.